**`add...MessageOfBlockParams` renames in the Claude API Java SDK v3**

`addUserMessageOfBlockParams` and its siblings add a message made from a list of content blocks. In v3 (API version `2026-10-21`) they have new names on the builders of `MessageCreateParams`, `StructuredMessageCreateParams`, `MessageCountTokensParams`, and `BatchCreateParams.Request.Params`. The standard and beta v2 names map to the same v3 name.

| v2 | v2 beta | v3 |
| --- | --- | --- |
| `addUserMessageOfBlockParams` | `addUserMessageOfBetaContentBlockParams` | `addUserMessageOfContentBlockParams` |
| `addAssistantMessageOfBlockParams` | `addAssistantMessageOfBetaContentBlockParams` | `addAssistantMessageOfContentBlockParams` |
| `addSystemMessageOfBlockParams` | `addSystemMessageOfBetaContentBlockParams` | `addSystemMessageOfBlocks` |